**`claude_skill_security_scan_override_updated`**

`claude_skill_security_scan_override_updated` is an activity type returned by `GET /v1/compliance/activities`, the Claude API's compliance activity feed. It records one of two things: an administrator allowed a skill version despite the verdict of its security scan, or that allowance was revoked. The type does not cover a skill that works as a plugin. For such a skill, the feed records `claude_plugin_security_scan_override_updated` instead.